**Q: There's a notice in Claude Desktop with a date when Auto mode's built-in safety check ends. We connect through our company's gateway. Should I stop using Auto mode, or is there something I need to fix?**

Carry on working; the preparation belongs to your administrator. The built-in safety check reviews Claude's actions in Auto mode and blocks the ones it judges risky. A message giving its end date means your administrator needs to prepare the organization's gateway and devices before that check ends. Tell whoever manages Claude Desktop on third-party (3P) or the LLM gateway. Gateway managers have steps to follow in Anthropic's guidance titled "Keep Auto mode working after the built-in safety check ends".